`environments.list`, `environments.retrieve` and `sessions.delete`, all under `client.beta`, cover routine housekeeping for Claude Managed Agents (beta) in the Ruby SDK. The first is called without arguments and returns the environments. The second takes an environment ID, which begins with `env_`, and returns that single environment. The third takes a session ID and removes the session.

```ruby
client = Anthropic::Client.new

environments = client.beta.environments.list
env = client.beta.environments.retrieve(environment.id)
client.beta.sessions.delete(session.id)
```